**Q: I'm new to our AWS setup and honestly don't know what data we already have lying around. I've also been told we'll be using Iceberg. Does the AWS Data Analytics plugin in the Claude marketplace touch either of those problems?**

Its marketplace listing mentions both. For finding out what already exists, the listing says that AWS Data Analytics covers "AWS Glue Data Catalog inventory and asset discovery," which means taking stock of what is recorded in the Glue Data Catalog and locating data assets. On the Iceberg side, the listing says that the plugin covers "managed Iceberg tables on S3 Tables," so the Iceberg coverage it describes is tied to S3 Tables in particular.